Four components stay within your network when you host Claude Managed Agents yourself: the applications that call the API, the server, its database, and the workers that poll for work. Whenever an agent needs the model, the server passes the call to a destination set in your configuration. That can be your own model gateway, Microsoft Foundry, Amazon Bedrock, or Claude Models on Google Cloud (Google managed), and it is the Claude API unless you choose otherwise. This destination is called the inference provider.